**Q: What fields does a plain text block need in MCP? I'm hand-writing the JSON my server sends back.**

In the Model Context Protocol (MCP) schema version 2026-07-28, that block is the `TextContent` type, which represents text provided to or from an LLM. Two fields are required: `type`, which must be the literal `"text"`, and `text`, a string with the text content of the message. Two more are optional: `annotations`, an `Annotations` object for the client, and `_meta`, a `MetaObject`.

```ts
interface TextContent {
  type: "text";
  text: string;
  annotations?: Annotations;
  _meta?: MetaObject;
}
```

If you have no hints to pass to the client and no metadata, `type` and `text` alone make a complete block.